An online chess-coaching service has pulled its Claude spending into a spreadsheet for a long time, through `/v1/organizations/usage_report/messages` and `/v1/organizations/cost_report`. Product managers now ask for finer breakdowns, and the developer plans to write a second reporting job on the same endpoints.

Those endpoints belong to the Usage and Cost API, which is the legacy reporting API for Claude Console organizations. The second job is a new integration, so it should be built on the Usage and Cost Analytics API instead. That API reports both usage and cost, and it offers more dimensions for grouping and filtering than the legacy one. It is in beta, which the team should factor into its plans.

The older spreadsheet job has a path forward too: an existing integration can be migrated from the Usage and Cost API to the Usage and Cost Analytics API.